**If I add the fallback to `initialize`, is my client fully compatible with servers on the 2025 Streamable HTTP versions?**

Not by itself. Model Context Protocol (MCP) servers and clients on revision 2026-07-28 that must interoperate with counterparts speaking versions `2025-03-26` through `2025-11-25` implement the behavior described in the corresponding older revision, for example Streamable HTTP as defined in `2025-11-25`. They do this in addition to the version-negotiation fallback, in which a client tries a modern request first and drops back to the `initialize` handshake if the server turns out to be legacy.

Both pieces are needed because those revisions shaped the transport differently, with `Mcp-Session-Id` sessions, a standalone GET stream and resumption through `Last-Event-ID`.